Editing one earlier message in a Claude Messages API conversation is enough to invalidate a `thinking` block that comes after it. The same holds for a modified `system` prompt or a modified `tools` definition, because the block is valid only while everything in that prefix matches what was there before. This dependence on an untouched `system` prompt, `tools`, and preceding messages is the rule of preserved thinking.